Stable is the release status of OpenTelemetry export on each of the three platforms that offer it: the Claude API, Claude Platform on AWS, and Claude Models on Google Cloud (Anthropic managed). The feature delivers traces of Messages API requests and Managed Agents sessions to an observability platform through a destination that the organization adds. How you sign in and get permission to manage destinations differs from one platform to another.